A team behind a code review bot is moving off Claude Opus 4.5 (`claude-opus-4-5-20251101`) before it retires on the Claude API on January 22, 2027. Their plan so far is to swap the model name, see what breaks, and keep a spreadsheet of fixes found by trial and error.

Anthropic publishes that list already. The Claude Opus 5.6 migration guide sets out what to change when leaving Claude Opus 4.5, so the team can work through it in place of the spreadsheet.

The guide stays useful if the bot ends up on Claude Opus 5.5 (`claude-opus-5-5`) and not Claude Opus 5.6 (`claude-opus-5-6`), because most of its changes apply to Claude Opus 5.5 as well. Since that covers most changes and not all, a team choosing Claude Opus 5.5 should also read "What's new in Claude Opus 5.6", which explains how the two models differ.